Ranking a client's funds from best to worst, or contrasting early funds with mature ones, is permitted in an alternative-investments brief, but doing new performance math is not. The fund performance metrics IRR, TVPI, DPI and RVPI appear just as the alts platform calculated them, with that platform cited. A metric the platform never returned is not derived from other figures. These limits on Claude are written into `/alts-brief`, one of the skills in Anthropic's Claude for Financial Advisors plugin.